**Q: I assumed Claude Code Setup dumps every possible automation on you in one long list. Is that how it works?**

That assumption is mistaken. The Claude Code Setup plugin analyzes your codebase and surfaces only the top 1-2 highest-value recommendations per category, the categories being MCP servers, skills, hooks, subagents and slash commands. To see more in one area, ask for that specific type. A prompt such as "what MCP servers should I use?" yields an expanded list of 3-5 options. So the count depends on the question: a general request gives one or two per category, and a type-specific request gives three to five.